# Older wording for a revoked OAuth token in `-p` mode and the Agent SDK

A revoked OAuth token was worded differently in earlier Claude Code releases when the request came from non-interactive mode (`-p`) or the Agent SDK. Current versions open the message with `Failed to authenticate: OAuth token revoked.` On versions before v2.1.287, the same condition did not mention the token at all and read `Your account does not have access to Claude. Please login again or contact your administrator.`